**Questions and answers about compartment IDs and Anthropic CMEK keys in AWS KMS**

*What is a compartment ID used for?*
It is the value that an AWS KMS key policy lists when a customer-managed encryption key (CMEK) for Claude Platform is limited to specific workspaces.

*Is listing compartment IDs mandatory?*
No. The condition is optional. The key policy from setup allows every workspace in the Anthropic organization to use the key. Once the condition is in place, any workspace that isn't listed can't use it.

*Where does the Claude Console show the ID?*
On the Data retention page, https://platform.claude.com/data-controls/retention. Choose the workspace in the dropdown menu at the top of the page, then copy **Compartment ID**, which appears under **Encryption key**.

*Can the API supply it instead?*
Yes. The Get Workspace endpoint returns the same value in a field named `compartment_id`.

*How many IDs does a Claude Enterprise organization have?*
One. It comes from claude.ai: under **Organization settings**, open the Data and privacy page at https://claude.ai/admin-settings/data-privacy-controls, go to the **Encryption keys** section, and copy the ID from your key.

*Does it matter whether the policy or the attachment comes first?*
It does. The workspace's compartment ID goes into the key policy first, and the key is attached to that workspace afterward.

*What about a workspace that doesn't exist yet?*
Create it without the key. Then copy its compartment ID from the Console or from Get Workspace, add the ID to the policy, and attach the key.